**Batch request ran past the server timeout without pausing**

*Experienced with Claude's Resumable Messages on `/v1/messages`. In a Message Batch, one request seems to have kept going beyond the server timeout. Can I tighten the limit from my Go code?*

You can't. A batch request that enables Resumable Messages (beta, header `resumption-2026-10-08`) isn't allowed to set `server_timeout_minutes`, which is `ServerTimeoutMinutes` in Go and C# and `serverTimeoutMinutes` in Java and PHP. The default server timeout is the one in play, and a batch request that reaches it might keep running instead of stopping, which fits what you saw. Avoid logic that counts on a pause at that moment. When a request does pause there, nothing special is needed: take its resumption token and send it back in a new batch, as with any other pause.